**Q: I assumed CRED just wanted an AI tool to write code faster. Wasn't it only about the coding step?**

No, the need was broader than that. As Anthropic's customer story describes it, the engineering team at CRED, an Indian fintech platform, had to accelerate its development cycles while maintaining the high quality standards essential for financial services. Speed alone would not have met that need. CRED therefore looked for an agentic coding solution, meaning an AI tool to which developers can delegate coding work, that could streamline processes across the entire software development lifecycle. The span ran from solution discovery and design through to implementation and testing, so writing code was only one stage among several.